**Redirects and DNS tricks in OAuth traffic from an MCP server under test**

A hostile MCP server could name a harmless OAuth URL that redirects to a cloud metadata address, or a hostname that resolves differently once it has been approved. Version 2 of the MCP Inspector defeats both: it re-validates each hop of a redirect chain, drops everything except content-negotiation headers when crossing to a different origin, and opens the connection to the very address it validated. These behaviors belong to its OAuth destination guard. When you set `HTTPS_PROXY`, name resolution moves to the proxy, which then has to keep metadata services unreachable.